Which log to open depends on the symptom when self-hosted Claude Managed Agents misbehaves on its development Docker Compose stack. Did the server fail to start at all? Look at the one-time container that creates the database tables, using `docker compose logs migrate`. Is readiness lingering at `degraded`, is every turn failing, or has the `database` check failed? Follow the server's output with `docker compose logs -f cma-server`. Does the agent answer while its tool call never finishes? The workers' messages appear in `docker compose logs sandbox`.